**Will my section parser still work on merged summaries?**

*My post-processing code reads tags such as `<parties involved>` from single-document summaries. If I switch long leases to chunk-and-merge with Claude, do I need a second parser?*

The prompts ask for one format, provided you follow Anthropic's Python example (default model Claude Opus 5.6). Its final prompt for meta-summarization, the step that combines chunk summaries, ends with the same format instructions as the single-document prompt:

```text
Provide the summary in bullet points nested within the XML header for each section. For example:

<parties involved>
- Sublessor: [Name]
// Add more details as needed
</parties involved>

If any information is not explicitly stated in the document, note it as "Not specified". Do not preamble.
```

Three rules carry over: bullets sit inside an XML header for each part of the summary, anything the document doesn't explicitly state is marked "Not specified", and the reply opens with no preamble.